The A-vs-B gold rule for evals that compare two Claude models is short: never use model A's outputs as the gold answers when the question is A versus B. Gold answers are the expected outputs that responses are scored against. Under reference-match scoring, which grades by closeness to the expected output, references written by a model reward imitation of that model. They do not reward being right, so the comparison is tilted toward A.